**The leading indicator column**

A leading indicator, in `/claude-api hillclimb`, measures whether the mechanism being tuned in a Claude-powered app fired. Typical choices are how often the agent wrote to memory, called the tool or produced the artifact. It gets a column of its own, apart from the eval score. The indicator answers "did the mechanism engage," and the score answers "did it help."